Investment decisions, due diligence and portfolio strategy are the three tasks that Morningstar says its Claude connector supports. To help with them, the company's listing states, the connector brings Morningstar's investment data and its independent research straight into a user's AI workflows, and it is powered by MCP. This connector is listed in the Claude marketplace as Morningstar Credit Analytics.